**Managing telemetry destinations for an organization from Rust**

Two paths cover the life of a telemetry destination. On `/v1/organizations/telemetry_destinations`, a `POST` adds one and a `GET` lists them as `Page<BetaTelemetryDestination>`. On `/v1/organizations/telemetry_destinations/{destination_id}`, `GET` reads, `POST` modifies and `DELETE` removes. Adding, reading and modifying each yield `BetaTelemetryDestination`, and removal yields `BetaDeletedTelemetryDestination`. The Anthropic Rust SDK maps these to `create(TelemetryDestinationCreateParams)`, `list(TelemetryDestinationListParams)`, `retrieve(TelemetryDestinationRetrieveParams)`, `update(TelemetryDestinationUpdateParams)` and `delete(TelemetryDestinationDeleteParams)` on the beta resource `client.beta().organization().telemetry_destinations()`.

```rust
// params: TelemetryDestinationUpdateParams; returns BetaTelemetryDestination
client.beta().organization().telemetry_destinations().update(params).await
```